**Q: I'm poking around the support-desk `example-run/` folder in single-agent-loop-kit and want the raw before-and-after data. Where is it, and where's the code change?**

Three paths under `examples/support-desk/example-run/` in `anthropics/single-agent-loop-kit` cover that.

- `results/baseline/` holds 24 graded rows and 24 traces for the support desk as it started.
- `results/v1/` holds the same set for the returns fold, the variant in which the returns subagent was folded into the main agent. It also contains `change.md`, a one-line note of what changed.
- `fold-returns.diff` is the code change behind v1.

The count of 24 matches the setup of the 2026-10-08 run, which used twelve eval tasks with two reps per variant.